The Zoom Video SDK Unity wrapper may use docs and feature names that differ in some cases from the native platform references. This warning appears in the Unity versioning and compatibility reference of the partner-built Zoom plugin for Claude, kept in the anthropics/knowledge-work-plugins repository. It is listed under "Contradictions or drift to watch" and reads: "Some docs and feature names may differ between wrapper and native platform references."